**Drawing a plant floor as one SVG**

To show a plant's floor on a page, the Claude for Manufacturing plugin redraws it in code as one inline SVG whose numbers are baked in. The layout's `Aspect` supplies the `viewBox`; the image fills `width: 100%` and sits in a wrapper with `overflow-x: auto`.

```html
<div class="floor-scroll"><svg viewBox="0 0 1600 1000" role="img" aria-label="Fairview floor view">…</svg></div>
```

The daily-production-report skill's `reference/floor-schematic.md` holds the rules and states for this drawing, which the plugin's artifact style guide calls the floor schematic.